To collect a GitHub username partway through a `tools/call`, an MCP server following Model Context Protocol proposal SEP-2322 (Multi Round-Trip Requests, created 2026-02-03) replies to the call itself, reusing the call's `id`. The elicitation goes in `inputRequests` under a server-assigned key, and state to be echoed back goes in `requestState`. What marks the reply as incomplete is `"resultType": "input_required"`.

```json
{"jsonrpc": "2.0", "id": 2, "result": {"resultType": "input_required", "inputRequests": {"github_login": {"method": "elicitation/create", "params": {"mode": "form", "message": "Please provide your GitHub username", "requestedSchema": {"type": "object", "properties": {"name": {"type": "string"}}, "required": ["name"]}}}}, "requestState": "foo"}}
```